Anthropic's Small Business plugin for Claude lists four skills under Customers & proposals: contract-review, grant-rfp-writer, proposal-builder and ticket-deflector. Its Operations & hiring group has five: hiring-screener, inbox-manager, inventory-planner, job-post-builder and restock. The Briefings group is the smallest of the plugin's groups, with only business-pulse and monday-brief.